TELUS was extending Claude into operational areas such as finance, planning and program management when Anthropic published its customer story on the company. The story says TELUS remained guided by a commitment to responsible innovation, which included deliberately choosing partners aligned with its ethical standards. Distinguished Engineer Justin Watts said: "We're rooting for Anthropic because we believe responsible AI development must win out in the market."